**Does auth-regression-pack just confirm that the emails arrive?**

It checks more than arrival. The `auth-regression-pack` skill, part of the Proxy Mail QA plugin in the Claude marketplace, runs a repeatable check of an app's sign-up, password reset and invitation emails and of the links in them. Link reuse and replaced links are both included in the check. Each run ends in a report that says what changed.